**The "weather" entry in `claude_desktop_config.json`**

The `weather` entry below registers a Python Model Context Protocol (MCP) server with Claude for Desktop on macOS or Linux. It tells the app that a server named "weather" exists and that it should be launched by running `uv --directory /ABSOLUTE/PATH/TO/PARENT/FOLDER/weather run weather.py`. The `command` field gives the program and `args` gives its arguments. Replace the placeholder with the absolute path to your project.

```json
{
  "mcpServers": {
    "weather": {
      "command": "uv",
      "args": [
        "--directory",
        "/ABSOLUTE/PATH/TO/PARENT/FOLDER/weather",
        "run",
        "weather.py"
      ]
    }
  }
}
```